**Q: Our nightly pipeline needs admin access to our Claude Console organization. Should it reuse the token I get from logging in on my laptop?**

An automated job has its own route. How you get an access token with the `org:admin` scope, which manages the whole Claude Console organization, depends on who makes the calls.

If the caller is an automated job and its platform has an identity provider, use Workload Identity Federation (WIF). An admin creates a federation rule that grants the `org:admin` scope, and the job gets its token through WIF.

Signing in with the `ant` CLI and the `org:admin` scope is the route for a person at a terminal, and that person needs the admin role. For a job with no identity provider, a Console Admin API key fits instead.